The n8n plugin is listed in the Claude marketplace at claude.com/marketplace/plugins/n8n under the short description "Access and run your n8n workflows". According to the listing, it lets a user talk to their own n8n instance directly from Claude. From there the user can create and test automations, and can search and manage resources like workflows, data tables and projects.